`list_content` is one of the 4 read-only tools in the Claude Academy connector. It lists what's published on Claude Academy, the free learning site for Claude that Anthropic runs at academy.claude.com. Individual lessons are treated differently from the rest of the catalog, because the tool includes them in its list only on request.